# Code review: printing the latest session's transcript

This review covers a script written with the TypeScript Agent SDK (`@anthropic-ai/claude-agent-sdk`). The author wants it to print messages from a project's newest session, including compact boundaries.

```typescript
import { listSessions, getSessionMessages } from "@anthropic-ai/claude-agent-sdk";

const [latest] = await listSessions({ dir: "/path/to/project", limit: 1 });
const messages = await getSessionMessages(latest.sessionId);

for (const msg of messages) {
  console.log(msg.message.content);
}
```

**Guard `latest`.** Fetching one session with `limit: 1` is correct, but the array can be empty. Check that `latest` exists before reading `latest.sessionId`.

**Pass `dir` and a limit.** Without `options.dir`, `getSessionMessages()` searches all projects for the session, although the project is already known here. `options.limit` sets the maximum number of messages returned, and `options.offset` skips a number of messages from the start if paging is added later.

**Request system messages.** `options.includeSystemMessages` defaults to `false`, so the script receives user and assistant messages only. Compact boundaries are system messages, and a `type` of `"system"` appears only when the option is `true`.

**Respect the `unknown` type.** Each `SessionMessage` has `type`, `uuid`, `session_id`, `message`, `parent_tool_use_id` and `parent_agent_id`. The `message` field is the raw transcript payload and is typed `unknown`, so `msg.message.content` can't be read without narrowing it first. The `type` and `uuid` fields are enough for this listing.

The revised version follows:

```typescript
import { listSessions, getSessionMessages } from "@anthropic-ai/claude-agent-sdk";

const [latest] = await listSessions({ dir: "/path/to/project", limit: 1 });

if (latest) {
  const messages = await getSessionMessages(latest.sessionId, {
    dir: "/path/to/project",
    limit: 20,
    includeSystemMessages: true
  });

  for (const msg of messages) {
    console.log(`[${msg.type}] ${msg.uuid}`);
  }
}
```